`custom_id` identifies an individual Messages request inside a Message Batch on the Claude API's Message Batches API. The value has to be unique, between 1 and 64 characters long, and built only from alphanumeric characters, hyphens and underscores. Expressed as a regular expression, the allowed format is:

```
^[a-zA-Z0-9_-]{1,64}$
```

Both `my-first-request` and `my-second-request` satisfy it.